An events-booking platform rotates a secret with a script inside its agent's sandbox. The script deletes the stored credential first and then saves a fresh one.

This pattern is risky in a `limited` cloud sandbox in Claude Managed Agents (beta), where the Claude API rejects some calls. A vault holds credentials for sessions, and sandbox code should not archive or delete a vault or a vault credential in order to replace it. If the archive or delete call succeeds, the old vault credential can't be used again. That holds even if the call that saves the replacement fails, which could leave the platform with the old credential gone and no new one stored.

Calls that save vault credentials should be made from the developer's own machine, CI or servers, so the rotation script belongs there.